**`analytics().apps().chat().projects()` and `analytics().artifacts()`**

The Anthropic Rust SDK method `client.organization().analytics().apps().chat().projects().list(ProjectListParams)` lists chat project activity. It calls `GET /v1/organizations/analytics/apps/chat/projects` and returns `Page<AnalyticsProjectActivity>` when awaited. The method `client.organization().analytics().artifacts().list(ArtifactListParams)` lists artifact activity by calling `GET /v1/organizations/analytics/artifacts`, and its awaited result is `Page<AnalyticsArtifactActivity>`.

```rust
// project_params: ProjectListParams
client.organization().analytics().apps().chat().projects().list(project_params).await;

// artifact_params: ArtifactListParams
client.organization().analytics().artifacts().list(artifact_params).await;
```